**Two limits of `user_profile_already_linked`**

`user_profile_already_linked` reports that a customer's Claude organization or one of the app's user profiles already has a connection, the record tying the two together. In Claude Platform OAuth linked billing (beta), it has two limits that affect how an app handles it. It gives no early warning, because the pushed authorization request succeeds despite the conflict. It also doesn't name the profile that holds the connection.